The Claude Code champion kit, Anthropic's guide for engineers who help teammates adopt Claude Code, gives two rules for answering "how did you do that?" The first is to reply with the prompt that was actually used rather than an explanation, since colleagues learn more by running it against their own problem. The second is to name the specific feature that unblocks the person. "Try plan mode—press Shift+Tab until you see it" is more useful in the moment than a documentation link.